`CMA_MAIL__USERNAME` and `CMA_MAIL__PASSWORD` are the environment variables for `mail.username` and `mail.password`, the name and password with which a self-hosted Claude Managed Agents server signs in to its SMTP server. Neither setting has a default, and they come as a pair: both or none. On Docker Compose, the name goes in the settings file as `username` under `mail`, and the password goes in `.env` in single quotes:

```text
CMA_MAIL__PASSWORD='your-password'
```